**Walk all pages of a Claude model list in C#. Manual loop needed?**

No hand-written paging loop is required, because the Anthropic C# SDK offers `Paginate()` on the page object. Await `client.Models.List()` to get a `ModelListPage`, then iterate with `await foreach`:

```csharp
var page = await client.Models.List();

await foreach (var m in page.Paginate())
{
    Console.WriteLine(m);
}
```

`Paginate()` goes through every page of results. The `Items` property is different: it holds only one page, so `foreach (var m in page.Items)` stops at the end of that page. Choose `Items` when one page is all you want and `Paginate()` when you need the complete list. The `await foreach` belongs on `page.Paginate()`, since the `Task<ModelListPage>` that `List()` returns is not itself async-enumerable.